**Full administrative reach with limited tools**

Rafael, operations director at a construction company, needs to run every administrative area of the Claude Enterprise organization that an Owner can. The company also wants him on the same approved models and connectors as the rest of his department. Making him an Owner defeats the second goal, because Owners take their permissions from the Owner role and skip custom roles.

Owner access, a beta permission on custom roles, satisfies both goals. It gives the role all the admin permissions of an Owner, while Rafael's capabilities, connectors, and models remain governed by the custom roles assigned to his groups. The permission matches the Owner role, not the Primary Owner role.

It is turned on from the role's Permissions tab in Organization settings > Roles, and it applies only when Rafael's role is "Custom" and he belongs to a group assigned to that role.